A telehealth scheduling vendor resells Claude-powered assistants to several clinics. An engineer there plans to route all clinic traffic, including appointment notes that contain protected health information, through the company's most tightly safeguarded workspace, assuming that more safeguards make it the right home for that data.

That plan breaks a firm rule on Claude Platform. Protected health information must never be sent to a workspace with Enterprise Frontier Safeguards (EFS) on. Requests that carry such data have to stay out of any such workspace.

The engineer should therefore find every code path that could place protected health information in a prompt and confirm that none of those paths uses the workspace with EFS turned on.